**A step to finish before shipping web automation with Claude**

People using your product should learn about the relevant risks, and agree, before Claude begins operating a browser in that product. The reason is that acting on live webpages differs from ordinary Claude API features: page content is untrusted, it can be written to manipulate Claude, and the actions Claude takes can have real effects. Disclosure and consent therefore come first, and enabling the feature comes second. The feature in question is the browser use tool, added to a Messages API request as `browser_toolset_20260801`.